Someone looking for what to actually run in the knowledge-wiki quickstart of `anthropics/claude-quickstarts` needs one file. Leaving aside the `prompts/` directory and `utilities.py`, the remaining contents of `managed-agents/knowledge-wiki` are there as setup for a single notebook. That notebook, the quickstart's runnable artifact, is named `distill_documents_into_knowledge_wiki.ipynb`.